For the job of developing Workday Extend apps, Workday offers an agent built specifically for that purpose. Tasks such as creating, scaffolding, editing or fixing an Extend app are the kind of work it takes on when Claude Code delegates to it through a plugin from the Claude marketplace. Workday's name for this purpose-built agent is Workday Developer Agent.